**Q: I'm on the company VPN and can reach our MCP server from my browser, but chat in the Claude app won't connect to it. Shouldn't it use my connection?**

It doesn't. Chat in the Claude app connects to a remote MCP (Model Context Protocol) server from Anthropic's cloud, and your own computer isn't the one making the connection, so your VPN access doesn't help. The server must be reachable over the public internet on port 443, the standard HTTPS port. If it sits on a private network, behind a VPN, or is blocked by a firewall, the connection fails. Add a sign-in before real users connect, because a server without one accepts requests from anyone who has its URL.